`BetaUserProfileEnforcementStatus` is a type in the Claude API's beta User Profiles API, which platforms use to register the end customers they serve. It reports Anthropic's enforcement status of one user profile and has four values:

```
BetaUserProfileEnforcementStatus = "unrestricted" or "pending" or "restricted" or "banned"
```

The set is not closed. More values may be added, and a caller that receives a value it does not recognize should read it as `restricted`.